**What the Compliance API calls a session run on a user's own machine**

When someone signs in to a Claude app with their organization account and runs a session on their own computer, Anthropic's Compliance API has a name for the result: a local session. The definition has three parts, namely the user's own computer, a Claude app, and the organization account sign-in. Such a session is what the `LocalListResponse` object describes, and the `LocalRetrieveResponse` object describes the same kind of session.